An end customer's project on Amazon Bedrock stands in for the EFS-enabled workspace of Claude Platform. EFS is Enterprise Frontier Safeguards, which keeps retained Claude prompts and responses in customer-controlled storage. A platform gives each end customer who uses EFS a separate Bedrock project in the platform's AWS account and links it to that customer's user profile. EFS is turned on for the project and stays off for the account. Wherever a Claude Platform instruction mentions a workspace with EFS on, the platform uses this project.